**Claude Opus 5.6 at default settings misses too many cases in our planning eval. Time to jump to Claude Fable 5.2?**

Try higher effort on Claude Opus 5.6 first. Its default effort is `medium`, so there is room to raise it and rerun the eval. For most workloads the recommended path is to start with `claude-opus-5-6` and move to `claude-fable-5-2` when evals still fall short at higher effort.

If the gap remains, Claude Fable 5.2 is the next step. It is the current Fable and Anthropic's most capable model open to all customers, meant for demanding reasoning and long-horizon agentic work. It costs $8 input and $40 output per million tokens, against $4 and $20 for Claude Opus 5.6.